# Troubleshooting OpenTelemetry export in Claude Desktop on 3P

These entries cover Claude Desktop on 3P (third-party deployments) exporting to an OpenTelemetry collector.

**Exports arrive without the credential header although `otlpAuthMode` is `inference-credential`.** That setting forwards the user's bearer-token inference credential, but certain credentials are never sent, among them an AWS profile, a Google credentials file and a Claude Console sign-in. Switch to `otlpHeadersHelper`, a script that prints collector headers as JSON. If the header does arrive and is refused, check that the collector accepts the credential as issued.

**Chats, tasks and Code sessions have gone silent.** They rerun the `otlpHeadersHelper` script as tokens rotate. When a run fails, they stop sending telemetry until the script works again, so test the script.

**Telemetry arrives without the helper's headers.** SSH sessions, WSL sessions and any session using `grpc` or a `.ps1` file get a single run of the helper, at the start. A failure in that run means telemetry goes out without its headers, and so do the app's own events. On Windows, supply an `.exe`, `.cmd` or `.bat` file.

**Users cannot rate Claude's responses.** Look at `otlpDesktopLogLevel` (since 1.9255.0). It sets the lowest level of the desktop application's own events to export, separately from tasks and Code sessions, and takes `off`, `error`, `warn`, `info` or `debug`, with `error` as the default. The value `off` also removes rating.

**An event named `lam_vm_edr_extension_install_completed` keeps appearing.** This is expected at every `otlpDesktopLogLevel` other than `off`, including the default. The app emits it each time the workspace VM reports that an endpoint security (EDR) package installed. To drop it, filter on the event name.